Since a florist's delivery app handed execution of its reschedule function to the SDK, some sessions sit waiting and the function never fires. The app's listener approves built-in and MCP tool calls but ignores requests for its own function.

The Claude Managed Agents session tool runner doesn't send confirmations; the event loop beside it does. That loop sends the `user.message`, and its `ask` branch must be extended to `agent.custom_tool_use`. With the beta sessions API in the Anthropic TypeScript SDK:

```typescript
case "agent.custom_tool_use":
case "agent.tool_use":
case "agent.mcp_tool_use":
  if (event.evaluated_permission === "ask") {
    await client.beta.sessions.events.send(session.id, {
      events: [
        {
          type: "user.tool_confirmation",
          tool_use_id: event.id,
          result: (await approve(event)) ? "allow" : "deny",
        },
      ],
    });
  }
  break;
```

`approve` is the app's own function, which asks a person or applies a rule and denies when the run is unattended. The loop only confirms; running the tool is left to the runner, which should come from the latest SDK.